**What is the zoom-cobrowse-sdk skill for, and at what point in a project should Claude reach for it?**

It is a reference skill covering the Zoom Cobrowse SDK on the web. You will find it in the partner-built Zoom plugin, which lives in Anthropic's knowledge-work-plugins repository on GitHub. The skill is not the place where a project begins. It is intended for after the work has been routed to a collaborative-support workflow, once that workflow is clear and implementation detail is what remains. The jobs it supports are browser co-browsing, annotation tools, privacy masking, remote assist and PIN-based session sharing.